**Setting the time limit once instead of on each request (Java)**

Repeating the same per-request timeout at every call site is unnecessary if an application wants one limit across its Claude API traffic. The Anthropic Java SDK accepts that limit at client construction and uses it as the default for all method calls. The builder method is `timeout`, and the value is expressed with `java.time.Duration`:

```java
AnthropicClient client =
    AnthropicOkHttpClient.builder().fromEnv().timeout(Duration.ofSeconds(30)).build();
```

With no such setting, non-streaming requests are allowed 10 minutes.